**Comparing tiny and tiny-design in the Tiniest Cloud plugin**

The Tiniest Cloud plugin for Claude ships with three parts: the Tiniest Cloud connector, which connects to app.tiniest.cloud, and two components named tiny and tiny-design. The names of these two components are similar, but their descriptions assign them different jobs. One is concerned with building and deploying, and the other with appearance.

| | tiny | tiny-design |
|---|---|---|
| Purpose | Build and deploy to Tiniest Cloud | Define how things built for Tiniest Cloud should look and feel |
| Project types named | Apps, websites, dashboards, reports | Apps, websites, dashboards, presentations, forms |
| Details in the description | Tiniest Cloud gives each one sign-in, per-user storage, backend functions and an LLM | A direction chosen for the product and its industry, palette and type, layout and balance, motion |

Apps, websites and dashboards appear in both descriptions. Reports are named in the description of tiny, while presentations and forms are named in the description of tiny-design.

The description of tiny makes one further claim about the services in its column. It says that Tiniest Cloud provides the sign-in, the per-user storage, the backend functions and the LLM (large language model) "with no keys or configuration." The description of tiny-design starts from a design direction suited to the product and the industry it belongs to, then lists palette and type, layout and balance, and motion.